Suppose the requested model writes half an answer, refuses, and the Claude API request wasn't streamed. The caller never sees that half. The fallback model doesn't get it either and starts fresh, so the response shows the `fallback` blocks at the front and then the fallback model's content. The discarded half remains a cost: it is listed in `usage.iterations` and charged. This is how server-side fallback (beta) treats non-streaming responses, unless the request enables Resumable Messages, which decides by other rules which blocks remain in `content`.